**Q: Must I hand-write all the setup for my first Claude Managed Agents agent, or can a tool do it?**

Claude Code can set up the agent for you. Enter this command in Claude Code:

```text
/claude-api managed-agents-onboard
```

The command has two parts: `/claude-api`, followed by `managed-agents-onboard`. It is a Claude Code command, so it goes into Claude Code and not into your shell prompt.

Doing it by hand remains an option in the Claude Managed Agents beta. That path is to create an agent (the model, system prompt, tools, MCP servers and skills), set up an environment where sessions run, start a session, and stream the responses.